A development cycle cut in half, 50 percent more formulations tested, and two and a half times as many raw materials considered as for the product being replaced: CEO David Humphreys cited these numbers to Anthropic when explaining Claude's role in R&D at TAMKO Building Products. He characterized that role as a thought partner for the team. The product that the figures describe is HailGuard, the roofing manufacturer's newest shingle at the time of the interview.